**`sessions get their files under /mnt/session`**

`sessions get their files under /mnt/session` is the line to look for in the output of `docker compose logs sandbox` after the restart that turns on the preview Files API for self-hosted Claude Managed Agents on Docker Compose. It is one of two checks. The other is a passing file store test in the server's logs. Start the clients again once both have succeeded.